**Q: The field on my Claude federation rule is named `subject_prefix`, so I assumed it always matches the start of the subject. Why are tokens with longer subjects rejected?**

Despite the name, prefix behavior needs a trailing `*`. In Workload Identity Federation, Anthropic compares the rule's `subject_prefix` with the JWT's `sub` claim. A value ending in `*` is a prefix match, and any other value must match `sub` exactly. The comparison is case-sensitive, so check capitalization too. A failure here appears in the Claude Console authentication history as `match_subject_prefix`. While you have the decoded JWT open, also go through the rule's `claims` map: every key in it is compared with the top-level JWT claim of the same name.